Marta runs a small translation agency and uses Claude for first drafts of client correspondence. A business partner asked her whether a government office could simply phone Anthropic and get details about her account, and she had no answer.

Anthropic's policy on governmental requests for user information covers this. Anthropic does not disclose information about customers or end users of its services in response to a government request unless the request follows valid legal process, such as a validly issued subpoena or warrant. An informal call does not meet that standard by itself.

Marta should pass along the one exception as well. Anthropic will depart from this rule when it believes there is an emergency that may result in imminent physical harm or death, and that providing the information without delay may avert that emergency.